To halt an agent over HTTP on a self-hosted Claude Managed Agents server, you need the agent's ID, a credential, the version header `anthropic-version: 2026-10-21` and the beta header `anthropic-beta: managed-agents-2026-04-01`. These go in a POST to the pause endpoint, `/v1/agents/{agent_id}/pause`. Here the credential is the server API key:

```bash
curl -sS --fail-with-body -X POST \
  "$ANTHROPIC_BASE_URL/v1/agents/agent_local_011CYm1BLqPXpQRk5khsSXrs/pause" \
  -H "anthropic-version: 2026-10-21" \
  -H "anthropic-beta: managed-agents-2026-04-01" \
  -H "x-api-key: $ANTHROPIC_API_KEY"
```

Replace the sample ID with that of your agent.